Sales channels, warehouses, enterprise resource planning systems (ERPs) and third-party logistics providers (3PLs) can be connected to an order management platform, and the data in a user's account comes from them. Eleven kinds of that data are readable by Claude: exceptions, automations, routing rules, integrations, locations, customers, products, inventory, fulfillments, shipments and orders. Claude reaches them through the Pipe17 connector, which opens the user's Pipe17 account to it.